**Q: TypeScript complains when I loop over web search results from the Agent SDK and read `.content` on each one. Aren't they all objects with links?**

Some aren't. In the TypeScript Agent SDK, the `WebSearch` tool returns a `WebSearchOutput` with `query`, `results`, `durationSeconds` and an optional `searchCount`. Each entry in `results` is either a plain string or an object with `tool_use_id` and a `content` array of `{ title, url }` items. Narrow the type before reading `content`:

```typescript
type WebSearchOutput = {
  query: string;
  results: Array<
    | { tool_use_id: string; content: Array<{ title: string; url: string }> }
    | string
  >;
  durationSeconds: number;
  searchCount?: number;
};

function links(out: WebSearchOutput) {
  return out.results.flatMap((r) => (typeof r === "string" ? [] : r.content));
}
```